**Design note: the dataset-generation prompt for an AWS coding evaluation**

*Context.* A custom prompt evaluation workflow for Claude opens with a clear goal for the prompt and with test data to try it on. Test cases can be written by hand or generated automatically with Claude. The Claude Academy course "Claude with Amazon Bedrock" generates them, using this prompt:

```text
Generate 3 AWS-related tasks that require Python, JSON, or Regex solutions.

Focus on tasks that can be solved by writing a single Python function, 
a single JSON object, or tasks that do not require writing much code.

Example output:
[
    {
        "task": "Description of task"
    },
    ...additional
]

Please generate 3 objects.
```

*What each part does.*

- **Subject.** The first line names the kind of task wanted: AWS-related, with a Python, JSON or Regex solution.
- **Scope.** The second paragraph limits the size of each task to a single Python function, a single JSON object or little code.
- **Format.** The example output shows the dataset's shape, a JSON array in which each object has a `"task"` key. A finished entry looks like `{"task": "Create a Python function to extract the AWS account ID from an ARN"}`.
- **Count.** The prompt states the number of objects to generate, 3, at the start and again at the end.

*Result.* The dataset generated in the course consists of realistic AWS work: pulling account IDs out of ARNs, writing JSON schemas for EC2 configurations and building regex patterns for S3 bucket names.